**A colleague told me that anyone streaming tool calls from Claude has to glue the JSON pieces together themselves. Is that really always necessary?**

Not always. If the Claude SDK you use offers an accumulator helper, the helper assembles the streamed tool input for you. In the Anthropic Python SDK, for example, you can call `stream.get_final_message()` on a stream from `client.messages.stream(...)` and read `block.input` on each `tool_use` block. Manual accumulation, meaning concatenating the `partial_json` strings from `input_json_delta` events and parsing them when the block closes, fits two situations: your SDK has no helper, or you want complete control over how the input gets assembled.